**Answer library, knowledge base, tags: which Vanta connector tools cover these?**

The Claude marketplace listing for the Vanta connector plugin names seven tools in these areas.

- Answer library: `addAnswerLibraryTags`, `addPendingAnswerLibraryQuestionAnswers` and `approvePendingAnswerLibraryQuestionAnswers`
- Knowledge base: `addKnowledgeBaseResource` and `addKnowledgeBaseTags`
- Tag categories: `addTagsToCategory` and `createTagCategories`

Adding pending question answers and approving them appear as two separate tools, and tagging has its own tool for the answer library and another for the knowledge base. Whether a given tool shows up for you depends on the features your connected Vanta organization has enabled and on your own permissions.